After trimming his agent's tools to a minimum, an engineer at a warehouse robotics company notices that it ignores the maintenance procedures stored in his GitHub repository. The folder layout hasn't changed, and the repository is still mounted.

The first thing to check is the `read` tool. In Claude Managed Agents (beta), procedures kept under a mounted repository's root `.claude/skills` directory are repository skills, each a folder with a `SKILL.md` file of instructions. Discovering them relies on `read`, which belongs to the agent toolset and is enabled by default. An agent with `read` disabled doesn't load repository skills.

If he switched `read` off while trimming, he should enable it again and start a new session, because the scan for skills runs once at session start. Agents left on the default setting already have the tool.